Leila, a technical writer, built a changelog skill on claude.ai and uses it through Claude Code in VS Code. In one run, Claude's reply quoted `${CLAUDE_PROJECT_DIR}` word for word where she expected her project's path, and a file she had referenced with `@` appeared only as its typed name.

The skill is synced, meaning Claude Code downloaded it from her claude.ai account. In a terminal or VS Code session, four things in a synced skill can reach Claude as literal text: `!` command lines, `@` file references, the `${CLAUDE_PROJECT_DIR}` placeholder, and the `${CLAUDE_SESSION_ID}` placeholder.

Leila should write the skill so that it still makes sense if those items arrive unprocessed. She needs to make that edit on claude.ai, since changes to files under `~/.claude/skills/synced/` aren't saved to her account and a later sync can overwrite them.